**Q: Does it really matter *when* an agent raises effort and adds a tool? It's the same two changes either way.**

Timing changed the bill by $0.20 a session in Anthropic's August 24, 2026 test of a triage agent on Claude Sonnet 5, with the 5-minute prompt cache and five sessions per arm. Sessions began at low effort, then made two cache-breaking changes: a switch to the default effort and one added tool. Made mid-session, at requests 12 and 17, they led to $0.95 per session. Made together on the first request after the first compaction, they led to $0.75. Sessions that stayed at default effort with no changes cost $0.81. The $0.75 beat $0.81 because of the early low-effort requests and second compactions in two no-change sessions, not because of caching.